**Parallelizable subtasks**

Parallelizable subtasks are independent pieces into which a task naturally decomposes, and they are one sign that a single agent has been outgrown. Anthropic's article "Building multi-agent systems: When and how to use them," published January 23, 2026, says that parallel subagents, helper agents working at the same time in separate contexts, can provide substantial speedups on such tasks. Its examples are research across multiple sources and tests for multiple components.